A product-description generator for furniture retailers runs on Claude Sonnet 5. Its developer has an open ticket, written months ago, to shorten prompts and raise customer plans before a model price rise on September 1, 2026.

That ticket rests on an outdated premise. On August 10, 2026, the introductory pricing for Claude Sonnet 5, $2 / $10 USD per MTok (million tokens), became the model's standard price. The increase to $3 / $15 USD per MTok that had been scheduled for September 1, 2026, was cancelled.

The developer should remove the $3 / $15 step from the billing calculator and keep $2 / $10 USD per MTok as the Claude Sonnet 5 rate on both sides of that date. Any plan change that was justified only by the scheduled increase has lost its reason.